**Halfway through a conversation, our user hands over a second dataset. Our Java backend has a Managed Agents session open already. How do we give the agent this new file without starting a fresh session?**

Use the session's resources endpoint. After uploading the dataset with `client.beta().files().upload(...)`, call `client.beta().sessions().resources().add(...)` with the session ID and a `ResourceAddParams`, which you import from `com.anthropic.models.beta.sessions.resources`:

```java
import com.anthropic.models.beta.sessions.BetaManagedAgentsFileResourceParams;
import com.anthropic.models.beta.sessions.resources.ResourceAddParams;

var resource = client.beta().sessions().resources().add(session.id(), ResourceAddParams.builder()
    .betaManagedAgentsFileResourceParams(BetaManagedAgentsFileResourceParams.builder()
        .fileId(file.id())
        .build())
    .build());
```

Note the nesting: the file ID sits inside `BetaManagedAgentsFileResourceParams`, and that object is handed to the `ResourceAddParams` builder through `.betaManagedAgentsFileResourceParams(...)`. This beta call in the Anthropic Java SDK attaches the additional file to the session that is already open.